**Q: The CA file for my MCP tunnel is on a remote box and my browser is on my laptop. Any way to clear "Needs certificate" without transferring the file?**

Paste it. On the tunnel detail page in the Claude Console, click **Add certificate**. You can either upload the CA certificate or paste its contents, so copying the text from your remote terminal is enough. In the MCP tunnels quickstart the file is `data/ca.crt`, the certificate of the CA that signed the proxy's server certificate.

Once it's added, the **Needs certificate** badge next to the tunnel's name goes away. Check that you copied the CA certificate and not the server certificate, `data/tls.crt`. MCP tunnels on Claude Platform are in research preview.